Dispatcher settings for a new proxy or address belong in the sandbox values files of both releases when you upgrade self-hosted Claude Managed Agents on Kubernetes from 0.16.0 or earlier. The dispatcher, which manages sandboxes, must already be stopped. Before adding the settings, read a session through the new proxy or address, and continue only when that request returns `200`. Apply the values with the running release's chart, and resolve any `.spec.replicas` conflict that comes up.